**Base URL for Zoom Video SDK REST calls?**

The base URL is `https://api.zoom.us/v2`. Every endpoint path in the Video SDK inventory kept by the partner-built Zoom plugin for Claude (the file `video-sdk-api.md` in anthropics/knowledge-work-plugins) begins with `/videosdk/`, and you append that path to the base URL. Listing sessions, for example, combines the base with the path `/videosdk/sessions`:

```
GET https://api.zoom.us/v2/videosdk/sessions
```

Other areas follow the same pattern, so account recordings are under `/videosdk/recordings` and storage settings are under `/videosdk/settings/storage`.